**An upstream's `auth` block and credential rotation in the Claude apps gateway**

The `auth` block of an `upstreams` entry in `gateway.yaml` holds the key, token, or key file that the Claude apps gateway uses with that model provider. The gateway reads these credentials at startup, so restart it after you rotate any of them. One field behaves differently: a new token in `identity_token_file`, the mounted OIDC JWT used for Workload Identity Federation, takes effect without a restart.